A beekeeping supplier runs its Java advice bot on a Foundry deployment hosted on Azure and wants Claude to look up current swarm-season news online. A colleague's prototype uses `WebSearchTool20260318`, and the developer is about to copy that class.

For this deployment, the right web search class in the Anthropic Java SDK is `WebSearchTool20250305`. It is the one to use in three cases: older Claude models, Vertex, and Foundry deployments hosted on Azure. The supplier's bot falls under the third case.

The class in the prototype, `WebSearchTool20260318`, is the variant with dynamic filtering. It is for Claude 4.6 and later models, Fable and Mythos included, and it comes from `com.anthropic.models.messages`. Web search is a non-beta feature, so the request is sent with `client.messages()`. Both the model and the hosting platform need checking before a class is chosen.